Standard usage limits on Claude Team and Enterprise plans cover ordinary conversations and projects, and they also cover searches of company knowledge. Asking "What is our vacation policy?" in the organization's search project counts toward those limits the same way other Claude activity does. The project in question is enterprise search, which appears in the sidebar as "Ask Your Org" or under the name an Owner gave it.